Object entries with `surfaces` in `disabledBuiltinTools` remove a web tool from one part of Claude Desktop on third-party (3P), and they require version 19.9903.0 or later. Older versions skip the object, leaving the tool on in every part of the app, so add objects only once devices run that release. Claude Code in a terminal has its own cutoff: when developers sign in to the Enterprise Admin Console organization from Claude Code, versions 2.1.358 and earlier skip every object. Removing the tool for them takes its plain name, which removes the tool everywhere.